**Replacing a hand-kept list of registered buckets**

An operations developer at a publishing group tracks, in a spreadsheet, which cloud buckets the company has registered with Claude Platform. The sheet keeps drifting out of date, and she wants an inventory script that asks Anthropic directly.

These buckets are customer-owned storage for Enterprise Frontier Safeguards (EFS), a beta offering that keeps workspaces' Sealed Safety Data in your own cloud account. The Admin API represents each one as an External Storage, which is Anthropic's record of the bucket, and one endpoint lists them all:

```text
GET /v1/organizations/external_storage
```

Results come newest first, 20 per page. Passing `?limit=` allows up to 1,000 per page. To fetch the next page, the script takes the `next_page` value from the response and sends it as `?page=`. Handling `next_page` lets the inventory cover results beyond the first page.